GitHub, Linear, Slack, Datadog and Sentry are among the tools a product engineer or designer at Ramp would have, and Ramp has tried to hand that full set to an internal background agent. Speaking with Boris Cherny for Anthropic's Office Hours series, CTO Rahul Sengottuvelu said the agent is at this point "basically a digital coworker." The agent is named Inspect, and Modal is where it runs in the background.